**Where Anthropic's buying agent appears and how a chat goes**

Anthropic's buying agent is a simple chat experience that helps customers understand which Claude plan is best for them. As described by Carl Johnson of Anthropic on September 30, 2026, it was deployed on the Contact Sales and Pricing pages, inside the Claude.ai product, and in Anthropic's emails. The customer begins by describing what their team needs. The agent then asks a few follow-up questions, answers questions about pricing, security and data, and recommends a plan and a seat count.